Will asking about speed rewrite my code? A developer of a SQL query explainer on the Claude API wonders this before trying `/claude-api latency-optimize`. The wording of the request decides it.

A request for changes is already permission to edit. "Make it faster", an idea to try, or "find what you can" lets the workflow modify the working tree without another prompt, and those edits stay uncommitted.

Other requests grant no such permission. The bare subcommand, a question, a request for links, or "change nothing" produces a description of the diff, which is then offered.

```
/claude-api latency-optimize change nothing
```

Permission to edit covers editing alone. Spending money on billed runs needs its own yes, and committing needs another, whichever phrasing started the session.